Three teammates at a board-game publisher have each uploaded rulebooks to Claude from their own scripts, and nobody has a complete picture of what is stored. One of them wants a quick Node.js script that prints everything.

The Files API, which keeps uploads for reuse in Messages API requests, can enumerate its contents. With the TypeScript SDK, the script iterates over `client.files.list()` using `for await`:

```typescript
import Anthropic from "@anthropic-ai/sdk";

const client = new Anthropic();

for await (const f of client.files.list()) {
  console.log(`${f.id}: ${f.filename} (${f.size_bytes} bytes)`);
}
```

Every pass through the loop yields one file, printed with its ID, name and size. Listing is free, so the script can run whenever someone needs it. It requires `@anthropic-ai/sdk` 0.119.0 or later and sends no beta header. Amazon Bedrock and Google Vertex AI do not offer the Files API.